**Q: We haven't picked a web framework for our MCP server yet. How much work is routing on a header like `Mcp-Method` in the common ones?**

SEP-2243, the MCP proposal created 2026-02-04 for the Streamable HTTP transport, compared five frameworks on header-based routing:

| Framework | Header-based routing |
| - | - |
| Flask (Python) | Needs middleware or decorators to extract headers before routing |
| Django (Python) | Needs custom middleware |
| Express (Node.js) | Easy via `req.headers`, but needs custom routing logic |
| Go (net/http) | Easy via `r.Header.Get()` |
| ASP.NET Core | Easy via the `[FromHeader]` attribute |

All five support path-based routing natively. The SEP is Final and kept as a historical record, so the current MCP specification is authoritative for protocol requirements.